Once a history listing has given you a `memver_...` ID, the next step is often reading that snapshot's text, because listings of versions in Claude Managed Agents memory stores (public beta) omit `content` by default. Reading the memory itself would return only its current head. The Python SDK call that loads a single version along with its content is `memory_versions.retrieve`:

```python
version = client.beta.memory_stores.memory_versions.retrieve(
    version_id, memory_store_id=store.id
)
old_text = version.content
```